**Q: Do I need to write an `input_schema` for web search like I did for my own function? The entries in `tools` look so different in Claude API examples.**

No schema is needed for it. The two kinds of entry have different shapes. Web search is a server tool that Anthropic runs, and its entry holds a versioned `type` and a `name`. A function you define needs a `name`, a `description` and an `input_schema`. Side by side in Python:

```python
# Server tool
{"type": "web_search_20260209", "name": "web_search"}

# Your own function
{
    "name": "get_weather",
    "description": "Get the current weather for a given location.",
    "input_schema": {
        "type": "object",
        "properties": {
            "location": {
                "type": "string",
                "description": "City and state, e.g. San Francisco, CA",
            }
        },
        "required": ["location"],
    },
}
```

Either shape goes in the `tools` list of a Messages API request.